**Q: Getting a 400: `messages.2.output_config: Extra inputs are not permitted`. I only added `output_config` to a system message. What's wrong?**

That error is what the Claude API returns when the beta header is missing. Setting `output_config.effort` on a system message is per-message effort, a beta feature, and it needs the header `mid-conversation-output-config-2026-07-01`.

The general form of the error is `messages.N.output_config: Extra inputs are not permitted`. `N` is the index of the `system` message in `messages`, so the `2` in your error points to the effort message. In the Python SDK, call `client.beta.messages.create` and add:

```python
betas=["mid-conversation-output-config-2026-07-01"]
```